**Q: Most of our audience already uses Claude every day. Is there a feature that turns that existing account into an account with us?**

There is: signing in with Claude, a login option on Claude Platform. People sign up or sign in to your application with their Claude account, and they can begin in either of two places, which are your connector in Claude and your app or website. You receive the name and email address they approve.

Factor its status into your plans. Signing in with Claude is a Beta Service, meaning prerelease software. Its endpoints, parameters, and behavior can change while the beta lasts, and it might not be suitable for production use.